**`client.Beta.Messages.NewToolRunner` in the Claude Go SDK**

`client.Beta.Messages.NewToolRunner` builds the tool runner, a beta helper that runs tools when Claude calls them. Tools come first, as a `[]anthropic.BetaTool`. The second argument is `anthropic.BetaToolRunnerParams`, whose `BetaMessageNewParams` field holds the model, token limit and messages. Ranging over `runner.All(ctx)` gives a message and an error at each step. Below, `getWeather` and `calculateSum` were created with `toolrunner.NewBetaToolFromJSONSchema`.

```go
client := anthropic.NewClient()
ctx := context.Background()

runner := client.Beta.Messages.NewToolRunner(
	[]anthropic.BetaTool{getWeather, calculateSum},
	anthropic.BetaToolRunnerParams{
		BetaMessageNewParams: anthropic.BetaMessageNewParams{
			Model:     anthropic.ModelClaudeOpus5_6,
			MaxTokens: 1024,
			Messages: []anthropic.BetaMessageParam{
				anthropic.NewBetaUserMessage(anthropic.NewBetaTextBlock(
					"What's the weather like in Paris? Also, what's 15 + 27?",
				)),
			},
		},
	},
)

for message, err := range runner.All(ctx) {
	if err != nil {
		log.Fatal(err)
	}
	fmt.Println(message)
}
```